Turning user needs and pain points into a finished product requirements document (PRD), wireframe or prototype took several steps in one product, as Yusuke Kaji recounted when discussing Claude Managed Agents with Anthropic. Tickets came from an agent that had chatted with users, and triage fell to a second agent or to human colleagues. Accepted tickets were then worked through with agents in quick iterations until the success criteria were satisfied. The product belonged to Rakuten, where Kaji was General Manager of AI for Business.